Before approving Claude for contract review, a manufacturer's general counsel asks a procurement analyst whether the team can use it without putting privilege or client confidentiality at risk. The analyst hopes to attach a vendor statement and close the ticket.

Anthropic believes lawyers can configure Claude's commercial offerings in a way that maintains privilege and confidentiality. Relevant pieces include the default of not training on customer content from Team and Enterprise plans, the Claude Platform and the API, retention periods that Enterprise Primary Owners and Owners can set organization-wide, and a lawyer visibly directing the work.

That belief is Anthropic's view as of June 2026, not legal advice, so it cannot settle the ticket. Whether a particular configuration meets the company's confidentiality, privilege or regulatory obligations is a question for its own counsel.